Before automating an application with Claude through the Messages API, check for three things: an MCP server, meaning a service that exposes its functions to Claude as tools; an API; or a command line. If any of them exists, it is the interface to use. Operating the app through its screen means accumulating screenshots in the conversation, which raises the cost step by step. Only software with none of the three, such as an old app offering just windows and buttons, calls for computer use.